# How to start a Claude Code background session from the shell

These steps launch a Claude Code session that runs without an attached terminal and shows up as a row in agent view, the research-preview screen that `claude agents` opens.

**1. Change into the project directory and pass the prompt with `--bg`.** The long form is `--background`. The prompt is the positional argument:

```bash
claude --bg "investigate the flaky SettingsChangeDetector test"
```

Don't add `-p` or `--print`. Print mode never starts the interactive session that `claude agents` attaches to, so Claude Code refuses that combination before creating any session.

**2. Answer the workspace trust dialog if it appears.** In a terminal, a directory you haven't trusted brings up the dialog first. Accepting starts the session, and declining exits without one. In a script or anywhere else a dialog can't be shown, the command exits with a `Workspace not trusted` error.

**3. Optionally choose the row's name.** Agent view normally shows an auto-generated name, and `--name` replaces it:

```bash
claude --bg --name "flaky-test-fix" "investigate the flaky SettingsChangeDetector test"
```

**4. Read the confirmation.** It gives the session's short ID, then the name if you passed one, then the management commands:

```text
backgrounded · 7c5dcf5d · flaky-test-fix
  claude agents             list sessions
  claude attach 7c5dcf5d    open in this terminal
  claude logs 7c5dcf5d      show recent output
  claude stop 7c5dcf5d      stop this session
```

A line reading `Starting background service…` may come first when the service that hosts background sessions isn't running yet.